Someone reading the documentation for the Enterprise Search plugin in Anthropic's knowledge-work-plugins repository will meet terms with two leading tildes, including `~~chat`, `~~email` and `~~cloud storage`. Each one is a placeholder that stands for a category of tool. A reader who does not recognize one of them, or who wants to find out which tools are connected, is directed by the README to the plugin's CONNECTORS.md file.